Handing over a wine-pairing chatbot to a new team, the outgoing engineer writes a checklist for anyone who grants a Google Cloud workload access to the Claude API. One entry needs an answer: how strict should the acceptance criteria be?

The criteria live in a federation rule, the Workload Identity Federation (WIF) resource that decides which Google-signed identity tokens become short-lived Claude API access tokens. Its `match` block should be as narrow as the use case allows. Four controls achieve that:

1. `claims.sub` holds the service account's full numeric unique ID, and `subject_prefix` is never used for Google tokens.
2. `claims.email` pins the readable address, so both values must match.
3. `audience` equals the exact value requested from the metadata server, which rejects tokens issued for other consumers.
4. On Google Kubernetes Engine (GKE), for `format=full` tokens, a `condition` such as `claims.google.compute_engine.project_id == "my-project"` restricts the rule to one project's nodes.